Google Cloud's Agent Platform, used as the provider for Claude Desktop on 3P with no custom base URL, has a model condition for MCP tool search: the feature applies to Claude 4.5 and later models. MCP tool search loads MCP tool schemas on demand instead of inlining each one into the context window. It is on by default for this kind of deployment from Claude Desktop 1.49585.0.